A team that wants each GitHub pull request to show whose approval is still missing can get that report from a check on the pull request itself. Anthropic's feature for this is Claude Approvals. The answer it gives depends on rules the repository sets in a policy file at `.claude/approvals.yml`, and billing can start once that file reaches the default branch.